A lecturer wants to clear out a chat but keep the slides Claude made in it. In Claude Desktop on third-party (3P), the dependable move is to copy the deck with **Duplicate** first. The copy isn't deleted with the chat and stays on the device until she deletes it.

The original is at risk. When the app or the user deletes a chat, the designs and decks made in it are deleted too, if `artifactsEnabled` is `true` at that time. Exceptions exist for those still in use (automatic deletion, 20.10192.0 or later) and those that several chats changed (20.3155.0 or later).

In 20.24353.0 or later, other cases also keep a design or deck, some past the retention period. For example, when the user deletes a chat, the app keeps a deck the user had worked on before the chat began, and a design that a remaining deck shows.